**Under the k12-teacher-skills CLA, I assume a company that sues over patents keeps its patent license until a court rules. Is that how it works?**

No, termination is tied to the filing date. Section 3 of the Individual Contributor License Agreement (CLA) v2.2 for Anthropic's k12-teacher-skills project addresses any entity that institutes patent litigation against the Contributor or any other entity, including a cross-claim or counterclaim in a lawsuit. If the litigation alleges that the Contribution, or the Work it was contributed to (a product owned or managed by Anthropic, PBC), constitutes direct or contributory patent infringement, then any patent licenses granted to that entity under the agreement for that Contribution or Work terminate as of the date the litigation is filed.